**Reviewer's checklist: reading a launch-review memo for gaming, government or consumer launches**

An attorney can use this checklist on a draft memo from the launch-review skill, which is part of the product-legal plugin in Anthropic's claude-for-legal repository.

**For every category, confirm the five fields that the skill requires.**
- Checked records what was looked at.
- Finding reads Clear, Needs work, Blocker or Skipped.
- Detail is specific to the PRD (product requirements document), not generic.
- Calibration follows the config CLAUDE.md: usually an FYI, usually needs work, or usually blocks.
- Action says what has to happen, who owns it and by when.

Any skipped category should show a one-line reason without padding.

**If the launch involves gaming, loot boxes or in-game currency,** look for loot-box odds disclosure, which the overlay (the skill's list of sector regimes) describes as CA AB 2476-style plus Chinese, Korean, Belgian and Dutch regimes. The memo should also surface the ESRB / PEGI descriptors In-Game Purchases, Loot Boxes and Real Gambling; state gambling law, including games-of-chance vs. games-of-skill lines and sweepstakes promotions law; FTC dark-patterns guidance; and Apple, Google and console store policies.

**If the launch involves government or the public sector,** look for FedRAMP at Low, Moderate or High, FAR / DFARS, and CMMC where applicable. StateRAMP and similar state-level equivalents belong there with state procurement rules. CJIS is listed for law-enforcement data and IRS Publication 1075 for tax data.

**If the launch involves consumer, retail or marketing activity,** look for FTC Act § 5, the Made-in-USA rule, the Green Guides, CAN-SPAM, TCPA with Shaken/Stir for calls, and state sweepstakes/promotions law. On auto-renewal, the overlay names ROSCA and CA ARL, and it says to verify whether NY GBL § 527-a (consumer) or GOL § 5-903 (B2B services) applies.